Punctual delivery does not keep a team's trust if the automated summary in its channel is wrong. For that reason, whoever automates a recurring report with Claude should inspect the first result before rolling the habit out further. With a CRM pipeline digest, three questions cover it: did it post, does it include the deals that changed stage yesterday, and does it read as colleagues expect? The check matters because the output goes into live tools, since Claude scheduled tasks have the same access as a regular task.